A graduate student halted a long multi-agent check of his thesis citations on Friday evening. On Monday he opened a new session, asked for the same job, and watched it begin again at citation one.

That behavior follows from how Claude Code dynamic workflows resume. A dynamic workflow is a JavaScript orchestration script that Claude writes and the runtime executes in the background. A stopped run is resumable within the same session only, and a new session starts the workflow fresh.

To keep the work already done, he needs to resume the run in the session where he stopped it. Once he has moved to a new session, he should expect every agent to run again and to use tokens again, which adds up because a workflow spawns many subagents. Dynamic workflows need Claude Code v2.1.154 or later, and the Python Agent SDK bundles a compatible CLI from version 0.2.90.